Flashcards generated from lecture notes are the whole product at one study-app startup, and its Python check of Claude's output loops through the sample lectures one after another. Nobody reruns it after small prompt edits, because the wait is too long.

An eval runner (the script that sends each test case to the app and grades the result) should run cases concurrently, with a bound on requests in flight. In Python, an `asyncio.Semaphore` sized near the Claude API account's rate limit supplies that bound:

```python
import asyncio

async def run_all(cases, max_in_flight):
    limit = asyncio.Semaphore(max_in_flight)  # near the account's rate limit

    async def one(case):
        async with limit:
            await run_and_grade(case)  # the app's own function

    for task in [asyncio.create_task(one(c)) for c in cases]:
        await task
```

A full pass then finishes in minutes rather than hours, and that turnaround is what makes it practical to edit the prompt, rerun, and compare.